A developer at an architecture firm is linking the firm's own bucket to the Claude workspace behind its proposal-writing tool. The response carries `approval_required`. His error handler knows only `grant_required`, so he assumes the two mean the same and prepares to ask for storage approval.

They concern different approvals. Both can come from the Admin API attach request for External Storage, the bucket registered for customer-owned storage under Enterprise Frontier Safeguards (EFS), which is in beta on Claude Platform. `grant_required` says that Anthropic's approval of customer-owned storage doesn't cover the workspace. `approval_required` relates to Anthropic's approval to turn off Anthropic Human Review.

His next step is to seek that second approval, following the process for setting up Enterprise Frontier Safeguards on Claude Platform. He also gives `approval_required` its own branch in the handler.